**Got an `Upload`. Now what?**

*Rust SDK for Claude. Built my `Upload` value. How do I send it, and what handle do I get back for using the file later?*

Pass it to `client.files().upload(...)` and await the result. In the Anthropic Rust SDK, that call sends the `Upload` to the Files API and returns a file object:

```rust
use anthropic::Upload;

let upload = Upload::from_path("report.pdf").await?.content_type("application/pdf");
let file = client.files().upload(upload).await?;
```

The handle you're after is the object's `id` field. Later messages point at the uploaded file through `file.id`. For a PDF, for example, you would write `DocumentBlockParam::from_file_id(&file.id)` to create a content block that refers to it, and put that block in a user message.